A hand-written agentic loop and the SDK tool runner are two ways to drive Claude API tool use. The hand-written loop leaves the whole protocol visible: the developer checks `stop_reason`, reads `tool_use` blocks, builds `tool_result` blocks, matches each `tool_use_id` and sets `is_error` on failures. The tool runner, `client.beta.messages.tool_runner()` in the Python SDK's beta namespace, does the repetition itself. It calls the API, runs the tools and appends their results until the loop completes, then the developer retrieves the final message.